**Keep the reasoning you can't read**

When Claude uses tools with extended thinking through the Claude API, some reasoning may come back in a form people can't read. Being unreadable is no reason to discard it. History-building code that keeps only blocks of type `thinking` misses this second kind, whose type is `redacted_thinking`, and both have to be preserved for follow-up requests such as the one delivering tool results. With the Python SDK, appending the whole content list to your `messages` avoids filtering by type altogether:

```python
messages.append({"role": "assistant", "content": response.content})
```